After adding a single line about token expiry to the config file, a developer at a veterinary clinic software company learns that the server now expects a signing key. She thought she was preparing a value for later and did not mean to switch anything on.

On a self-hosted Claude Managed Agents server, agent identity, the feature that issues agent tokens, turns on as soon as any `agent_identity.*` setting is present, and `agent_identity.token_lifetime` counts as one. From then on the server needs two things:

- `agent_identity.issuer` (environment variable `CMA_AGENT_IDENTITY__ISSUER`), the `https://` URL that agent tokens carry as their `iss` claim.
- Exactly one place for the signing key: `key_file`, `key_secret`, or `kms_key`.

She can remove the line until she is ready for tokens, or supply the issuer along with one key location. Two key locations do not meet the requirement.